Suppose a Claude agent is given a memory store or a tool, and the eval results look as if it were not there. "The model can't do this" is a tempting reading, but a disconnected component would produce the same picture. Before blaming capability, a developer confirms that a written value can be read back through the eval's own path, or that the tool is in the agent's tool list. The suspect to rule out first is the wiring.